Ten cases run three times each over five rounds already come to 150 transcripts, and a page that embeds them all balloons. A custom results page for an eval hillclimb on a Claude app, built beyond `report.html`, avoids this cases x reps x rounds growth by linking to transcripts, tool results and large artifacts. One thing may be displayed inline: the artifact on which the grade depends. An artifact from the held-out test split is always a link.